An internal routing proxy for a ticketing platform tags each Claude request with custom headers. After the upgrade to the `anthropic` Python SDK 1.x, one call raises an error, and another delivers only one of the two tags it used to send.

The error comes from a `bytes` header value, which 1.x rejects and which needs `.decode()`. The missing tag comes from sending the same header under two casings. SDK 1.x merges `default_headers`, `extra_headers`, `with_options(default_headers=...)` and `ANTHROPIC_CUSTOM_HEADERS` case-insensitively, so a later entry replaces an earlier one of the same name, including headers the SDK sets itself. Code that needs both values sends one comma-joined value:

```python
extra_headers={
    "X-Route-Tag": "events,priority",
    "X-Trace-Id": trace_id.decode(),
}
```

The header names above are the proxy's own. Whether both tags are still wanted is the team's call. Most projects need no header edits at all.